Surge AI's Chartography benchmark (2026) contains 100 chart-reading questions, and Anthropic measured Claude models on the complete released set using its own implementation on Claude Managed Agents. The runs had tools available, and Claude Sonnet 4.6 did the grading in place of the reference judge. Scores from these runs can be compared with one another, but not with the published leaderboard or with the Claude Opus 5.5 system card, which uses a different grader and `max` effort. Spreads between runs reached 10 points.